Sofia's script for drafting newsletter blurbs takes the first item of Claude's reply and assumes it is the answer. That assumption is unsafe. A Claude API response is a list of content blocks, and it can start with a thinking block, so `response.content[0]` is not always the text. The Claude Cookbook notebook "Generate synthetic test data for your prompt template", which calls `claude-sonnet-5-5` through the Anthropic Python SDK, picks the block by its type instead of its position:

```python
response = CLIENT.messages.create(
    max_tokens=8000,
    messages=messages,
    model="claude-sonnet-5-5",
)
message = next(block.text for block in response.content if block.type == "text")
```

Here `CLIENT` is `anthropic.Anthropic()` and `messages` holds her user turn. The last line returns the text of the first block whose `type` is `"text"`, skipping a thinking block that comes before it.